GitHub access in Claude Managed Agents connects a session to GitHub in two ways. Repositories are mounted in the sandbox, the environment where the session's tools run. The GitHub MCP server is the second part, and it is used for pull requests. Mounting supplies the repository contents, and the MCP server covers the pull request side.